The `ant` CLI, Anthropic's client SDKs, and its libraries are tools for calling the Claude API yourself. With them, you send each request and handle each response. Claude Code, the Claude Agent SDK, and Claude Managed Agents operate one level higher. Those three products provide the agent loop, tool execution, and runtime.